**Q: I'm a plant manager and want to fix a line on our Claude for Manufacturing config profile page. I assume I just edit the HTML? And will our labour rate be visible there?**

Hand-editing is not how that page works. The plugin's `onboarding` skill produces the config profile page as an HTML artifact in the house style, defined in `shared/artifact-style.md`, to serve as the plant's own readable record. It is a rendering of the `## Plant context` memory block, the authoritative configuration, and it is regenerated rather than hand-edited, so a change belongs in the block.

The labour rate's number will not appear. For each commercial rate, the page shows its state, who gave it and the date, and it never renders a rate value.